**Study card: placing and displaying a custom Claude widget**

This card covers the widgets that Claude makes on request in Claude for iOS, which are in beta on the Pro, Max, and Ultra plans.

**Placement.** The device gets a new widget after the Claude app is opened once. From there, touch and hold the Home Screen and tap "Edit," then "Add Widget." Choose Claude, swipe to Widgets in the desired size, and tap "Add Widget." In the sheet that opens, tap "Choose," tap your widget, and tap outside the sheet to close it.

**If the list is incomplete.** A missing Claude entry means that the app requires Face ID or Touch ID, since iOS hides the widgets of such apps; touch and hold the Claude icon and tap "Don't Require Face ID." A missing Widgets entry under Claude calls for iOS 26.4 or iPadOS 26.4 or later and an updated Claude app. The message "This widget isn't available for this account" means that the plan doesn't include widgets.

**After placement.** Touching and holding the widget offers two changes. "Edit Widget" lets you show a different widget in the same spot, and tapping a size resizes it. The small size reaches further than the Home Screen: it can show in StandBy, CarPlay, and on an iPad Lock Screen.

**Readability.** Widget text gets larger where there is room when the device's text size is above the default. A large widget shows less content in larger text at accessibility text sizes. For colors that are hard to tell apart, ask Claude to add words or symbols to the widget.